A row with an absent field or a cut-off prompt can sit unnoticed among hundreds of cases in an eval for a Claude API application. Finding it costs little, because a short script can load every case, validate it against the schema, tally the missing fields and mark clearly malformed rows. Set size does not limit the approach: broken rows, truncation, duplicates and skew all surface in small and large sets alike. In the three-tier case-set audit, this work is called tier 1, the programmatic checks.